**Postmortem: the accuracy figure that would not move**

*Context.* A team was comparing prompt variants with the hillclimb eval report tooling from the Claude API skill. Their harness wrote one CSV file per variant, a layout different from `.claude/hillclimb/<flow>/`, so they needed a custom adapter. An adapter has a single obligation, `adapter.load(path) -> dict`: read the files that exist and return a dict in the hillclimb state schema (v2). That dict is handed to `render.render(state)`, which produces `report.html`; `build-report.mjs` shows the one-line call.

*What happened.* After the run, a reviewer re-graded several cases by hand and computed a corrected `accuracy` for one variant. An engineer wrote it into that variant's `variants[].metrics` and rebuilt. The report still showed the old percentage.

*Cause.* `accuracy` was already present in the examples' `scores`. Once a metric shows up in the `scores` of any example, the renderer disregards the per-variant value. The headline `% (n/N)` was never a saved number either. Each aggregate is calculated from `examples[].results` during rendering, which is also why the figure agrees with the listed rows when a split or tag filter is active.

*Fix.* The adapter was changed to apply the hand-graded results to the affected `scores` entries in `examples[].results`. On the next build the percentage changed, in the full view and in the filtered views.

*What stayed in `variants[].metrics`.* The team kept one value there: a `train_score` read from `summary.json`. No example carries that metric, so it is the kind of variant-level number the field serves as a fallback for.